**Q: People on my team would love to type @ in a chat and pull in a Drive or Box file. Does Claude Desktop on 3P do that?**

Yes, once an administrator sets `mcpFileMentionsEnabled` ("Let members add files with @") to `true`. This boolean, available since version 20.12914.0, is off otherwise. Typing @ then lists files from the member's own Google Drive and Box, provided `managedMcpServers` has those servers at Google's or Box's address. Google Drive also counts when it is behind your gateway or on a server of that name.

What members type after @ goes to those services before they send the message. Some settings leave the list empty, including `mcpPersistentAlwaysAllowEnabled` set to `false`.